**Which control shortens reasoning on Claude Fable 5.2?**

A support bot that needs quick replies may have carried a system prompt sentence telling Claude Fable 5.1 to skip deliberation, and that model usually complied. After a migration to Claude Fable 5.2 the sentence can no longer be relied on: Anthropic's tests found that it did not prevent thinking once effort was `medium` or higher. Take the sentence out of the prompt. The setting to adjust is the effort parameter, which governs thinking depth and should be lowered.